**The `resumption-2026-10-08` beta header**

`resumption-2026-10-08` is the beta header for Resumable Messages on the Claude API, the feature that lets a paused turn be continued with a resumption token. As a beta feature, it is provided under your agreement with Anthropic, such as the Commercial Terms of Service, and under the Beta Services section of the Service Specific Terms. Once a request enables it, the Resumable Messages rules for SDK helpers, tools, message threads and other features apply. They replace the steps that those features' own pages give for the same stop.